**Q: Our web app waits for Claude's complete reply and then renders it all at once. My manager wants us to optimize time to first output anyway. Is that worthwhile?**

Not in the app's current form. Time to first output (TTFT) measures the wait until Claude's first text or tool call appears, after any thinking, and it suits cases where a person watches the response stream. In an application that doesn't stream, that timing means little until streaming is added. The `/claude-api latency-optimize` workflow will still use TTFT if you choose it, but it says plainly what the number can and can't show. Should you start streaming Claude API responses to the page, TTFT becomes a meaningful measure.